# Code review: moving a Python sample to Claude in Amazon Bedrock

**Goal of the change:** run a sample written in the style of the Claude Platform 101 course against Claude Sonnet 5 through Amazon Bedrock's bedrock-mantle endpoint.

**Submitted lines:**

```python
client = anthropic.Anthropic()
message = client.messages.create(
    model="claude-sonnet-5",
    max_tokens=1024,
    messages=[{"role": "user", "content": "Hello, Claude"}],
)
```

**Comment 1: the import and client.** Several lessons in that course build their client with `anthropic.Anthropic()`. For bedrock-mantle, replace the import and the client line with `AnthropicBedrockMantle`, which takes the AWS Region as `aws_region`.

**Comment 2: the model ID.** This ID lacks its prefix. Claude in Amazon Bedrock names models with IDs that start with `anthropic.`, so the value has to be exactly `anthropic.claude-sonnet-5`. The model ID is the thing to check whenever the SDK raises `NotFoundError`, which is status 404 and means AWS couldn't find something the request named.

**Comment 3: the dependency.** Install Anthropic's Python SDK with its Amazon Bedrock support:

```bash
pip install -U "anthropic[bedrock]"
```

**Comment 4: output.** The reply is never displayed. Loop over `message.content` and print the blocks of type `"text"`.

**Suggested version:**

```python
from anthropic import AnthropicBedrockMantle

client = AnthropicBedrockMantle(aws_region="us-east-1")

message = client.messages.create(
    model="anthropic.claude-sonnet-5",
    max_tokens=1024,
    messages=[{"role": "user", "content": "Hello, Claude"}],
)

for block in message.content:
    if block.type == "text":
        print(block.text)
```

**Before porting more samples:** the three swaps (import, client line, model ID) are not enough for every lesson. Some of the course's samples rely on features that Claude in Amazon Bedrock does not support, and the Claude in Amazon Bedrock documentation lists those features.